Client-side fallback is the Claude SDK's way to retry refusals on another model, where a refusal is a response to a request that a safety classifier declined. It is configured as one setting on the client, which suits developers who already use the SDK. The feature is in beta. Each retry it makes is another request, unlike server-side fallback (also in beta), where the Claude API retries inside one request.